**Code review: displaying Claude Enterprise spend limits in Python**

A teammate submitted this snippet for a USD-billed organization. It uses the Python SDK and the Spend Limits API to label a member's cap:

```python
spend_limit = client.beta.organization.spend_limits.retrieve(
    "spl_01AbCdEfGhIjKlMnOpQrSt"
)
label = "unlimited" if spend_limit.amount is None else float(spend_limit.amount)
```

**Comment 1: the wrong row is being read.** `retrieve` calls `GET /v1/organizations/spend_limits/{id}`, which returns a configured row. A `null` amount there tells you only that no numeric limit is set. It cannot separate an unlimited member from one restricted to included usage. That answer is in the member's effective row, where `null` means unlimited and `"0"` means no use of Claude beyond the plan's included usage.

**Comment 2: the units and number type are off.** Amounts are strings in minor units of the billing currency, so `"50000"` is $500.00 USD and not fifty thousand dollars. Parse a decimal, divide by 100, and stay away from binary floating-point for large values.

Suggested replacement:

```python
from decimal import Decimal
import anthropic

client = anthropic.Anthropic()

for effective_limit in client.beta.organization.spend_limits.effective.list(limit=20):
    scope = effective_limit.scope
    if scope.type == "user":
        amount = effective_limit.amount or "unlimited"
        if amount != "unlimited":
            amount = Decimal(amount) / 100
        spent = Decimal(effective_limit.period_to_date_spend) / 100
        print(f"{scope.user_id}: {spent} of {amount}")
```

The revised loop iterates the effective list, filters to rows whose scope type is `user`, and converts both figures from cents. The string `"0"` is truthy in Python, so a zero limit prints as 0 and is never mislabeled as unlimited. The key needs the `read:spend_limits` scope.